A cheese maker keeps aging-room reports in Google Cloud Storage. Claude's access was set up too broadly and acts as a staff member, so the developer wants it narrowed to reading, under the service account's own identity.

That means updating a `gcp_service_account_key` credential through the Claude Tag API (beta, Claude Enterprise organizations only). Changing any `auth` setting, such as `scope` or `token_endpoint`, requires the secret too: `key` for this type, `private_key` for `oauth2_jwt_bearer`. Otherwise the update returns `400` with `credential_auth_required`. The sent secret replaces the stored one.

```json
{
  "auth": {
    "type": "gcp_service_account_key",
    "key": "TEXT_OF_JSON_KEY_FILE",
    "scope": "https://www.googleapis.com/auth/devstorage.read_only",
    "subject": null
  }
}
```

For these two types, only the fields sent in `auth` change, and `null` resets an optional one. Clearing `subject` makes Claude act as the service account.